Copying a working example looked like the fastest route for a developer of a chess-coaching app. She took the sample that runs an SDK worker inside the sandbox, put it in her per-session container, and found that it expects a credential her launch script deliberately withholds.

The launch script is correct. The samples for running the SDK worker inside the sandbox read the environment key. In production on a self-hosted Claude Managed Agents server, a session's container must not receive `ANTHROPIC_ENVIRONMENT_KEY`, because the server accepts that key for every session in the environment. The samples therefore don't work there as they are.

She adapts the code rather than passing the key in. The container gets the work item's secret, valid for that one session only, in a file that only the container's user can read, with `ANTHROPIC_WORK_SECRET_FILE` set to its path.